A developer experimenting with the Claude Cookbooks wanted to know what ground the long sample insurance document covered before writing test questions against it. He was looking for material on how claims get refused and how suspected fraud gets escalated.

The sample Acme Insurance manual at `cost_optimization/assets/policy_manual.md` in Anthropic's claude-cookbooks repository has made-up sections on both. On refusals, it covers the denial procedure, appeals and partial denials. On fraud, it has a point-based rubric of fraud indicators, where a cumulative score of 6 or higher requires an SIU referral, plus mandatory SIU referral triggers and SIU handling rules. It also describes Examination Under Oath, a formal, sworn examination of the insured, and coordination with the National Insurance Crime Bureau and law enforcement. Acme Insurance is fictional, so his questions test against invented rules, not real policy.